**Still on Claude Opus 4.6 here and haven't upgraded. Do I need a newer Opus to keep inference in the US?**

An upgrade isn't required. Claude Opus 4.6 supports data residency, meaning you can choose where inference runs with `inference_geo` (`"us"` or `"global"`). The same holds for Claude Opus 4.7, Opus 4.8, Opus 5, Opus 5.5 and Opus 5.6.

All six Opus models support it through the Messages API on three platforms: the Claude API, Claude Platform on AWS, and Claude Models on Google Cloud (Anthropic managed). Through Claude Managed Agents, support covers two of them, the Claude API and Claude Platform on AWS.

Budget for the price difference: on Claude 4.6 and later models, `inference_geo: "us"` costs 1.1x the standard rate across all token pricing categories.